A contractor is leaving, and Kofi is taking inventory of what's in her account on the team's build server. She used Claude there over SSH for months, and he wants to know where the conversation history ended up.

For Claude Desktop SSH remote sessions, Claude Code keeps its own data on the host, in the SSH user's `~/.claude/` folder and `~/.claude.json` file. Session transcripts are part of that data, so Kofi starts with those two paths. They aren't a complete inventory, however. Claude Code and the programs that it starts, such as MCP servers, can write elsewhere in the home directory too, so he should review the rest of the contractor's home directory as well.